**Three meanings of "stop" in the Claude Agent SDK for TypeScript**

The Stop hook, the `stop_reason` field and the `stop_task` request share a word but serve unrelated purposes. Two consecutive releases, 0.3.162 and 0.3.163, changed all three.

| Name | Kind | Purpose of the change |
|---|---|---|
| Stop and SubagentStop | Hook events | Send feedback and continue the turn |
| `stop_reason` | Field on an assistant message | Detect a refusal |
| `stop_task` | Control request | Clear tasks that are already gone |

**Stop and SubagentStop hooks** can keep work going. Version 0.3.163 let both events return `additionalContext` inside `hookSpecificOutput`. The feedback is not treated as an error, and the turn carries on. Use it when the main agent or a subagent should receive a further remark without a failure being signalled.

**`stop_reason`** is something an application reads. Version 0.3.162 made refusal error messages carry `stop_reason: "refusal"` together with `stop_details`. Both appear on the assistant message and in session transcripts, so live consumers and tools that process saved transcripts can detect refusals without matching the wording of the error.

**`stop_task`** is something a client sends. Version 0.3.163 made it return success when the target task is already gone, covering the `not_found` and `not_running` cases. An interface that shows a chip for each task can rely on that success to prune stale chips. A successful response does not show that the task was still running when the request arrived.